During a team demo, a data scientist's notebook stops with a traceback when an updated custom skill for Claude fails to upload. A custom skill is a directory of organization-specific expertise. She would prefer a readable status message that the next lines of the cell can check.

The Claude Cookbook custom skills notebook defines a helper, `create_skill_version`, that wraps the Anthropic Python SDK call in try/except:

```python
from anthropic import Anthropic
from anthropic.lib import files_from_dir

def create_skill_version(client: Anthropic, skill_id: str, skill_path: str):
    try:
        version = client.skills.versions.create(skill_id=skill_id, files=files_from_dir(skill_path))
        return {
            "success": True,
            "version_id": version.id,
            "created_at": version.created_at,
        }
    except Exception as e:
        return {"success": False, "error": str(e)}
```

Success yields the version ID and creation time, while failure yields the error text. She checks `result["success"]` and prints either `result['version_id']` or `result['error']`. The helper is notebook code that she defines herself.